Because the Claude Files API has left beta, Ruby code no longer has to opt in with a header before uploading or downloading files. One condition applies: the installed Anthropic Ruby SDK has to be recent enough. Calling `client.files` with no beta header requires version 1.64.0 or later, so a project on an older release needs an upgrade first.